**Four mistaken beliefs about streaming with the Claude API Python SDK**

*"Streaming is only for interfaces that show text live."* Streaming is the recommended default even for code that wants nothing but the finished answer. Opening a stream and calling `.get_final_message()` yields the whole message, adds timeout protection, and requires no event handling:

```python
with client.messages.stream(
    model="claude-opus-5-6",
    max_tokens=64000,
    messages=[{"role": "user", "content": "Outline a chess course"}]
) as stream:
    final_message = stream.get_final_message()
```

*"A plain call accepts any `max_tokens`."* A large `max_tokens` on a non-streaming request can end in `ValueError`. The Python SDK estimates how long the request will take and declines those expected to exceed about 10 minutes, since a connection that sits idle gets dropped.

*"Once I stream, I have to rebuild the response myself."* With the `messages.stream()` helper, the SDK already assembles the text, the tool inputs and the usage, and `stream.get_final_message()` hands them over. Lists of text fragments and running token counters add nothing. The exception is the low-level form, `client.messages.create(..., stream=True)`, which returns only the raw event iterator and accumulates no final message.

*"The stop reason is in the event with 'stop' in its name."* The `stop_reason`, which tells why generation ended, arrives in `message_delta`. The job of `message_stop` is to report that the message is complete.